GrowSurf is a plugin listed in the Claude marketplace. Its listing sums up the plugin in one line: "Build and manage GrowSurf referral and affiliate programs with Claude." A user adds the plugin to Claude and connects a GrowSurf account, and Claude can then work on a chosen program through tools whose names begin with `growsurf_`, such as `growsurf_create_campaign`.